The value `unrestricted` in `enforcement_status` says one narrow thing about a Claude Platform user profile: it shows no open restriction or ban. Anthropic can still refuse a request that carries the profile's ID, for a reason that neither `enforcement_status` nor `enforcement_actions` reveals. When you ask Anthropic about a refusal like that, provide both the request ID and the user profile's ID.